Corrupted video, or a wrong frame size or color, in a Zoom Windows Meeting SDK app can come from mishandled rotation (0°, 90°, 180°, 270°) or from misreading the pixel format. A buffer sized at `width * height * 3` is the wrong assumption, says the Zoom plugin's troubleshooting guide, and the right size is `width * height * 1.5` bytes. That total is one Y plane of `width * height` bytes plus U and V planes of `(width/2) * (height/2)` bytes apiece, which is the layout of YUV420 (I420) rather than RGB.